A restart is routine on one deployment tool and a fallback on the other, when an MCP tunnel in Claude Enterprise begins serving the certificate from a certificate authority (CA) that setup added. Watching the `mcp-proxy` log for `TLS certificate reloaded`, and creating the proxy and tunnel client containers again if it hasn't appeared after 2 minutes, is the Docker Compose method. Running `kubectl -n mcp-tunnel rollout restart deployment/mcp-tunnel` as soon as verification prints `OK` is the Helm method.